A feature flag named `identity_assertion_authz_grant` gates one product's handling of Identity Assertion JWT Authorization Grants (ID-JAGs), the tokens that MCP clients exchange for access tokens in Enterprise-Managed Authorization. The handling stays off unless the flag is enabled. It covers issuing as well as accepting, follows revision 04 of the IETF ID-JAG draft, and arrived in version 2.2.0. The product is the Janssen Project, marked Available in both roles.